A travel company runs its itinerary-planning agent on Claude Managed Agents with an API key from a non-default workspace. A developer wants to log a clickable Anthropic Console link for each session, and searches the session response for the workspace value. He finds nothing.

The session response has no workspace field, and the Console has no session route that works without a workspace. The trace URL needs the workspace that the API key belongs to, and `default` is valid only for the organization's Default workspace. He should copy the workspace's ID from the Console URL bar, or keep it as a config value next to the API key. In TypeScript, with `workspaceId` read from that config and `session` holding the created session:

```ts
console.log(
  `https://platform.claude.com/workspaces/${workspaceId}/agents/sessions/${session.id}`
);
```